Hana, a technical writer, dislikes switching to a shell. Her team's publishing job pauses to ask which site version to update, and she wonders whether she can respond where she already works.

The job is an MCP task, long work that a Model Context Protocol (MCP) server runs itself for Claude Code. Its question can sometimes be answered without a terminal:

- **VS Code extension**: a form can open on Claude Code v2.1.346 or later.
- **Desktop app, local session**: a prompt can open if the task asks while Claude is still replying to her message.

Neither is guaranteed. If nothing opens, or she declines, Claude Code asks the server to cancel the task, unless an `Elicitation` hook accepts the request. A terminal session therefore remains the recommended place. A claude.ai connector's task in the desktop app is handled separately, through a card that appears.